An advisor is preparing for a review with a married couple and wants figures pulled from the custodian. The custodian keeps accounts and owners but has nothing that ties the two spouses together as a family. How does the right set of accounts get chosen?

In Anthropic's Claude for Financial Advisors plugin, the rule file `account-only-systems.md` assigns that step to Claude and places it before the system's read, the request that pulls data from the custodian. Claude is told to search the system's client and account-owner records by the household members' names, then ask the advisor which of the accounts belong to this household. The order matters because the read cannot work out the household on its own: a custodian has no household object to look up, and the advisor is the one who says which accounts belong.